A quarterly permissions review at a climbing-gym membership platform turns up custom IAM roles and bucket labels that nobody on the team remembers writing. The reviewer marks them for removal.

They came from `customer-bucket-setup-gcs.tf`, the Terraform file that builds the Google Cloud Storage bucket for customer-owned storage. That feature of Enterprise Frontier Safeguards (beta) on Claude Platform keeps a workspace's Sealed Safety Data in a bucket in the company's own cloud account. Whatever the file created has to stay exactly as created, since an edit can lose data or end Anthropic's access to the bucket.

The reviewer should take the file's rules, roles, grants and labels off the list, neither changing nor removing them. Two related edits are also ruled out: switching versioning off, and adding a lifecycle rule that deletes objects.